**Q: I've been checking `service_tier` in my Claude Messages API responses to see whether a request ran in fast mode, and I never see "fast". Am I missing something?**

You're reading the wrong field. `service_tier` only takes the values `"standard"`, `"priority"`, `"batch"` or null. The inference speed mode used for the request is reported separately, in `usage.speed`. That field is `"standard"`, `"fast"` or null.

Both fields sit side by side in the `usage` object, and both can hold the string `"standard"`, which makes them easy to mix up. In Python, on the parsed JSON response:

```python
ran_fast = response["usage"].get("speed") == "fast"
```

Written this way, a null `speed` yields `False` instead of an error.